The cleanup code in a museum-exhibit research tool closes a row whenever it hears that a worker has shut down. Rows for finished helper agents stay open, and so does the row for the main agent, even after the whole job is archived.

In Claude Managed Agents (beta, header `managed-agents-2026-04-01`) each worker is a thread in a session, and `session.thread_terminated` is only one of the ways a thread's end appears. A subagent that finishes its work goes `idle` and does not terminate. An advisor thread does terminate, once its consultation completes. The threads of a workflow run terminate when the server archives them, by the end of the run.

The main agent's row is the primary thread. `session.thread_terminated` fires for child threads only, so the primary thread's end, including archiving the whole session, surfaces solely as `session.status_terminated`. The tool must subscribe to that webhook to close the row.